A manufacturing engineer works in Claude Code inside a git repository, in a session where nothing can be published, and needs a paused quote request remembered. Claude for Manufacturing, a reference plugin in anthropics/claude-plugins-official that is not actively maintained, normally stores open work on a private page. With no artifact tools, or when a call is refused, its skills write the open-work blocks to `CLAUDE.local.md` at the workspace root (Claude Code) and the files, such as intake forms and bid records, to `plant-setup/open-work/` beside the task. The skill says once that these last only as long as that folder. Because this workspace is a git repository, the skill adds `CLAUDE.local.md` to `.gitignore` if it is not already ignored, and says so. The data never goes in the export folder, a shared or synced folder, or a file a repository commits.